**JSON body for `setPublisherModelConfig`, EFS prep?**

*Platform on Google Cloud. Need Google retention and sharing off for a Claude model. Which fields?*

Two fields inside `publisherModelConfig`, with an `updateMask` that names both:

```json
{
  "publisherModelConfig": {
    "claudeFeatureConfig": {"advancedAiEnabled": false},
    "dataSharingEnabledProvider": "MODEL_PROVIDER_UNSPECIFIED"
  },
  "updateMask": "claudeFeatureConfig.advancedAiEnabled,dataSharingEnabledProvider"
}
```

That one request disables Google's data retention and data sharing together, for a single model. Enterprise Frontier Safeguards (EFS, in beta; Google Cloud says Preview) requires both off for Claude models in all linked projects, so send it again for each project, model, and endpoint where either is on. If you use the Cyber Verification Program, check with your Anthropic account team before sending it.